**Why a second chat in a Claude project lacks the first chat's context**

A person pastes a draft into one chat of a Claude project, opens another chat in the same project, and expects the draft to be available there. It isn't carried over as context, because chats within a project don't share context with one another on their own. The exception is information added into the project knowledge base, which Claude uses across all of that project's chats.